Where should a utility company's billing-chat developer spend a one-week cost-cutting budget: polishing the instructions or changing settings? Anthropic's first search with `hillclimb`, the Claude API skill's evaluation-driven tuning command, offers a data point from tau2-bench retail (September 6, 2026, caching on).

The savings came from two levers. Setting Claude Opus 5's effort to `low` made tasks 17% cheaper, and switching to Claude Sonnet 5 at `low` brought the total to 61%. Prompt edits changed behavior without lasting gain. One told the agent to look up orders after login instead of asking for an order ID; the turn it freed became another lookup turn, so cost didn't move.

On that workload, cost per task was set by the number of turns and the cached prefix each turn re-reads, not by wording. For a similar multi-turn agent, test effort and model first.